The `CONNECTORS.md` of `engineering-workflow`, an example plugin in the create-cowork-plugin skill from Anthropic's knowledge-work-plugins repository, lists three placeholders. Each one stands for whatever tool the user connects in that category:

```markdown
| Category | Placeholder | Included servers | Other options |
| --- | --- | --- | --- |
| Project tracker | `~~project tracker` | Linear | Asana, Jira, Monday |
| Chat | `~~chat` | Slack | Microsoft Teams |
| Source control | `~~source control` | GitHub | GitLab, Bitbucket |
```

Linear, Slack and GitHub are the included servers.